**I assumed a proper AI policy has to run many pages. We're a 20-person nonprofit adopting Claude. Is there a template?**

Length is probably not your problem: most organizations with fewer than 50 staff won't need more than a single page. Anthropic provides an AI use policy template as a starting point for nonprofits, and there is a Google Docs version for anyone who doesn't have a Claude account yet. If you do want a fuller document, NTEN's AI for nonprofits resource hub offers two downloadable policy templates, one from NTEN and one from ANB Advisory Group, along with community examples. Larger organizations usually begin from one of those. The Integration lesson in the AI Fluency for nonprofits course also walks through drafting a policy step by step.